Amara wants Claude Code to stick to her project folder, because it once picked up an outdated config from a neighboring checkout. She works in a container with `bypassPermissions` mode and assumes that mode lets every read through.

The `permissions.blockReadsOutsideWorkingDirectories` setting, which requires Claude Code v2.1.257 or later, covers this case. While it is on, no permission mode auto-approves reads outside the working directories. Recognized file-reading Bash commands such as `cat` prompt even in `bypassPermissions` mode, and an unsandboxed retry can prompt too. In auto mode, the classifier model can review such commands instead, depending on the connection and on server-side review.

If Amara has a shared folder that Claude does need, the `permissions.blockReadsExemptPaths` key exempts paths. On an exempt path, some file-reading commands such as `cat` follow her permission rules and mode.